# Test plan: confirming Inference hooks behave as configured

Scope: a Claude Enterprise organization with Inference hooks pointed at a test AI security server, the HTTPS service that returns allow or deny verdicts.

**Preconditions.** A rollout percentage inspects just a chosen share of requests, so note its value before treating a missing call as a bug. Shadow mode observes verdicts without acting on them, so tests of blocking need it off.

| # | Setup | Action | Expected result |
|---|---|---|---|
| 1 | **Check prompts and tool calls** left at its default (on) | Send a governed prompt | One `prompt` event, before inference starts |
| 2 | As 1, **Validate tool calls** off | Trigger a tool call in Cowork through the O365 MCP connector | No `tool_call` event; the prompt and the returning tool result are still checked |
| 3 | As 1, **Validate tool calls** on | Trigger a response with several tool calls | `tool_call` fires before any call runs, and one verdict covers them all |
| 4 | **Check prompts and tool calls** off | Repeat 1 and 3 | Neither `prompt` nor `tool_call` fires, since both need this setting |
| 5 | **Check files** on (beta) | Upload a file that a file check covers | `file` fires before the file is stored |
| 6 | Any | Let Claude's final response return to Cowork | Not hooked today, so the server isn't asked |
| 7 | Shadow mode on | Have the server deny a prompt | The verdict is observed and the user isn't blocked |
| 8 | Exclusion for a chosen role | Send as a member on **Custom roles** who has that role | Exempt |
| 9 | Same exclusion | Send as a member meeting only one of the two conditions | Not exempt |